**"Chunk" in a custom content document**

A chunk is the smallest unit that Claude can cite. In a custom content document for Claude API citations, chunks correspond one to one with the text blocks in the request, and the API splits them no further. Ten blocks give ten chunks, however long or short each block is. The developer's choice of block boundaries is therefore the choice of citation granularity: short blocks allow narrow citations, and long blocks allow only broad ones.